A bioinformatics researcher named Samir spent the first hour of a Claude Code session installing tools and sorting out configuration, then began writing the actual sequence parser. He needs to free some context, but he wants the parser discussion left exactly as it is.

Claude Code's rewind menu, opened by double-tapping Escape on an empty prompt, has two summarize options that work relative to a checkpoint. Every user prompt creates a checkpoint. "Summarize up to here" summarizes everything before the checkpoint, which compresses a long setup phase while keeping the implementation parts intact. Samir uses it at the checkpoint where the parser work began.

The other option, "Summarize from here," summarizes everything after the checkpoint. It would suit a later moment, such as when Samir has finished a side conversation about plotting libraries and simply wants that space back.